"The traffic is encrypted and the connections only go outward, so it must count as zero data retention," a developer writes in the design notes for a board-game café's reservation bot. The bot lets Claude call table-booking tools on a Model Context Protocol (MCP) server inside the café's network.

The note is wrong. The route in use is an MCP tunnel on Claude Platform, and this research-preview feature is not eligible for zero data retention (ZDR). Any workload that has to run under ZDR cannot treat MCP tunnels as covered.

An accurate note would point to the Security model section of the MCP tunnels on Claude Platform page, which describes the data-flow boundary and subprocessor details. Cloudflare is a subprocessor for the preview. It cannot read MCP request or response payloads, but it receives connection metadata such as the egress IP address, connection timing and byte-volume.